**The `system` prompt in a migration that enables workflows**

An agent's `system` prompt tells it when to start a workflow run, a background run of many agents in Claude Managed Agents (beta). When an agent moves from the `coordinator` type to `multiagent_20261001` with `workflows: {"type": "enabled"}`, that instruction travels in the same `agents.update()` call as the new block. These Python values would be sent together:

```python
system = ("You coordinate engineering work. For a change across many files, "
          "start a workflow run that reviews them in parallel.")
multiagent = {
    "type": "multiagent_20261001",
    "subagents": {"type": "enabled", "predefined_agents": [reviewer.id],
                  "inline_agents": {"type": "disabled"}},
    "workflows": {"type": "enabled", "predefined_agents": [reviewer.id],
                  "inline_agents": {"type": "disabled"}},
}
```